A success message for adding a plugin marketplace did not always mean that its name was valid in older Claude Code releases. A marketplace whose `marketplace.json` set `name` to `_internal`, which breaks the plugin id naming rule by opening with an underscore, was reported as added rather than refused. That behavior applied to versions before v2.1.295, the release from which Claude Code rejects the add and directs you to have the maintainer change the name.